`effective_organization_settings` is the `type` value of the object that Anthropic's Compliance API returns from `GET /v1/compliance/organizations/{org_uuid}/settings`. The object has four top-level fields, shown here with the arrays emptied:

```json
{
  "type": "effective_organization_settings",
  "organization_id": "91012d09-e48b-438e-a489-1bebfd8fa6f9",
  "settings": [],
  "api_keys": []
}
```

Here `organization_id` is a bare UUID, equal to `uuid` in the organizations list. On Activity Feed, chat, and project records, a field with the same name holds an `org_`-prefixed ID instead.